**We sometimes invite people from other companies by email to edit an artifact. When one of them publishes, can I spot that in the compliance activity feed?**

Yes. The `claude_artifact_published` activity from the Compliance API (`GET /v1/compliance/activities`) has an optional boolean named `actor_outside_organization`. It is true when the person who published belongs to a different organization than the one that owns the artifact, and someone invited by email who accepted editor access is exactly that case. Older events don't have the field at all, and you should treat its absence as false. In practice, flag a publish as external only when `actor_outside_organization` is present and true.